At a veterinary clinic, a Go assistant lets Claude reschedule appointments through a tool. The developer wrote a loop around the tool runner that inspects each reply and drops moves the receptionist dislikes, yet the appointments get moved anyway.

The behavior comes from how the runner works. `BetaToolRunner`, the beta helper in the Claude API Go SDK's `toolrunner` package, automates the tool use loop. It always runs the tools that Claude requests, and it appends the assistant message and the tool results itself. The surrounding loop has no way to deny a call.

The receptionist's check belongs inside the tool's handler, ahead of the code that moves the appointment. An error returned there reaches Claude as a `tool_result` with `is_error: true`, and the work never runs. Handlers for one turn run concurrently, so the check must be safe to call in parallel.